**Moving a Linked billing app to another workspace**

*We want customer traffic in a different workspace of our Claude organization. Is it just a setting?*

The setting is one of several steps. In the Linked billing beta on the Claude API, requests with a customer's own access token run in the app's default workspace. To move it, go in this order:

1. Confirm that the operator service account, which bills your customers, is a member of the new workspace.
2. On the **Client authentication** tab, click **Change workspace**, select the workspace, and click **Save**.
3. Wait a few minutes for `auth.claude.com` to receive the change.
4. Refresh the OAuth tokens of every customer with a refresh token.
5. Have customers without one approve again with the same scope.

Archive the earlier workspace only afterward, if it's no longer needed.